An identity engineer named Hassan registered his company's own Entra app for the Claude Office add-in. Some users now fail to sign in with `AADSTS50194: …not configured as a multi-tenant application` / `Use a tenant-specific endpoint`, and he is looking for a manifest setting that would fix it.

The debug command of Anthropic's claude-for-msft-365-install plugin names two conditions behind this error. The app set in `graph_client_id` (or the `entra_scope` resource app) is a single-tenant app, and the add-in build is old enough to still request tokens against the `/common` authority.

Newer builds resolve a tenant-specific authority automatically when `graph_client_id` is set. The fix is therefore to have the affected users update to the latest add-in version. Hassan can stop editing the manifest, because there is no manifest workaround on an old build.